**`mcpdo`**

`mcpdo` is an experimental connection client for Model Context Protocol (MCP) servers. It connects to a server once and keeps that connection open across many commands. There is no separate package to obtain, because `@modelcontextprotocol/inspector`, the package that provides the MCP Inspector's Web, CLI and TUI clients, installs it as well. It is built on the same core as those three clients.